The essay feedback template in the `/law-student:bar-prep-questions` skill (Anthropic's claude-for-legal law-student plugin) counts spotted issues, lists missed ones, rates each issue's rule statement, comments on analysis and organization, and ends with a verdict plus what to fix:

```markdown
## Essay feedback

**Issues spotted:** [X] of [Y]
**Missed:** [list — these are points left on the table]

**Rule statements:** [Accurate / close / wrong — for each issue]

**Analysis:** [Did they actually apply, or just list rule + facts?]

**Organization:** [Clear or muddled]

**If this were graded:** [Pass / borderline / not yet — with what to fix]
```

Claude fills it in after the student writes a practice bar essay.